**One container per session when self-hosting Claude Tag**

An organization that chooses a self-hosted environment for Claude Tag's Slack sessions should keep every session in a container of its own. In practice, every runner process gets a new container or VM, and that container or VM is torn down as soon as the process exits. No filesystem carries over from one runner restart to the next. The runner uses `--capacity 1` and leaves the drain grace flag at its default, `--drain-grace-sec 0`.

```
--capacity 1 --drain-grace-sec 0
```